The Coralogix plugin's listing in the Claude marketplace states its benefit in terms of time: "Spend less time jumping between tools and more time understanding what your telemetry is telling you." The sentence closes a description of Claude working with a team's logs, metrics and traces. It is the listing's own claim about what the plugin offers its users.